**Where can I read what Anthropic does with our feedback data?**

*Question:* Claude Team Owner here. Before I touch the Rate chats toggle, where is the handling of thumbs up / thumbs down data explained?

*Answer:* Go to Anthropic's Privacy Center and open the article titled "How long do you store my organization's data?" It has more information on how Anthropic collects, uses, and stores feedback data. The title mentions only storage, but it is the article to consult for collection and use of feedback as well. After reading it, you can set "Rate chats," the setting that lets a Primary Owner or Owner of a Claude Team or Enterprise plan manage whether members can submit thumbs up / thumbs down feedback to Anthropic.